Samir is ready to put together a shoe rack he designed with Claude. He needs a list of pieces and an order of assembly, and he recently redrew one shelf himself, so he doubts the instructions still match.

In Claude 3D Builds, which is in beta on Pro, Max, and Ultra plans, every design comes with a view named Build it. It shows the parts he needs and can include files for making them. If no assembly steps appear there, he asks for them in the chat.

His doubt is reasonable: after a design is edited by hand, the steps in Build it may be out of date. Clicking "Update" has Claude update them.